**Q: Building my first web app with Claude. Can I just put the API key in the front-end JavaScript and skip writing a server?**

Call the Claude API from your own back end instead. Code that runs in your users' browsers is visible to them: anyone using the webpage can read a credential in that page's code, including your API key.

The typical arrangement has two hops. Your web front end sends its request to your back end. The back end holds the credential and makes the call to the Claude API. Have the back end build a new request when it does so, because a browser request forwarded unchanged keeps its `Origin` header and the Claude API treats it as coming from a browser.